**A tutoring app with a long blank pause**

A developer builds a math tutoring app on the Claude API. Students type a hard word problem, then stare at an empty screen until the whole solution appears. The developer has added a spinner, but would prefer to show something about how the problem is being worked out.

Claude Platform's thinking feature fits here, combined with streaming. Thinking is the reasoning Claude does on a task, and streaming means receiving output piece by piece. An application can stream a summary of Claude's thinking: it displays the summary as it arrives, and then it displays the answer. The tutoring app would render the summary first and the solution after it.

Anthropic's example "Streaming thinking summaries" gives a sample of this pattern at https://platform.claude.com/docs/en/build-with-claude/thinking/examples/streaming-thinking-summaries.